**Claude: what it can be used for**

Claude, from Anthropic, can be used for seven broad kinds of work. It writes in different formats and styles, teaches new subjects, summarizes text, and helps with code. It also acts as a debate or brainstorming partner, translates between languages, and analyzes images. Its strength varies within some of these areas: in coding it is best at Python, and among human languages it is best at English, with translation succeeding to varying degrees.